An application has just finished running a custom tool for a Claude Managed Agents session and also wants to revise the agent's constraints. The session is idle with `stop_reason: requires_action`, so order matters: one request carries the tool result event first and the added system context after it. Sending that context by itself, or pairing it with a `user.message`, gets it rejected as long as tool events remain pending. With async tools, a `user.message` in the same request can also precede it. This ordering rule governs the `system.message` event.